`output-300k-2026-03-24` works with more models than Claude Opus 5. Sent as a beta header on the Message Batches API, it allows up to 300k output tokens on these eight others as well:

- Opus: Claude Opus 5.5, Claude Opus 4.8, Claude Opus 4.7, Claude Opus 4.6
- Sonnet: Claude Sonnet 5.5, Claude Sonnet 5, Claude Sonnet 4.6
- Haiku: Claude Haiku 5.5

The higher limit is for batch requests, not for the synchronous Messages API.